**Model profile: prompt caching on Claude Fable and Claude Mythos**

Prompt caching in the Claude API stores a rendered prompt prefix so that later requests read it at a discount. Two properties of a model decide how useful this is: the shortest prefix it will cache, and what a read costs relative to base input price.

**Shortest prefix.** Claude Fable 5, Claude Fable 5.1, Claude Fable 5.2, Claude Mythos 5, Claude Mythos 5.1 and Claude Mythos 5.2 all cache from 512 tokens, a value to verify in the prompt caching docs before relying on it. Mythos Preview is the exception in the family, with a 2048-token minimum.

**Read price.** Four of these models have the lowest read multiplier, 0.025× base input price. In dollars that is $0.20/MTok on Claude Fable 5.2 and Claude Mythos 5.2, and $0.25/MTok on Claude Fable 5.1 and Claude Mythos 5.1. For comparison, Claude Opus 5.6 and Claude Opus 5.5 read at 0.05× ($0.20/MTok), Claude Sonnet 5.6 and Claude Sonnet 5.5 at 0.05× ($0.10/MTok), and the remaining models at roughly 0.1×.

**Write price.** Creating an entry carries a premium that depends on the TTL, the entry's lifetime: 1.25× for 5 minutes, 2× for 1 hour. The longer TTL survives gaps in bursty traffic but must be read more times to earn back its write.

**Putting them together.** On a model that reads at about 0.1×, one write and one read on the 5-minute TTL total 1.35×, against 2× with no caching. The 1-hour TTL needs at least three requests, which total 2.2× against 3×. Cheaper reads move those totals in proportion to the read price: on Claude Fable 5.2 the same two-request sum is 1.25× + 0.025× = 1.275×.